**Code review: pull request tools for a Claude Managed Agents agent**

The change under review adds custom tools to an agent in Claude Managed Agents (beta). Custom tools are operations that Claude requests and the application runs. The author proposed three tools named `create_pr`, `review_pr`, and `merge_pr`, each with a one-line description, and each returning the complete internal record of the pull request.

**Comment 1: merge the three tools.** These are related actions on the same thing. Replace them with one tool that takes an `action` parameter. A smaller set of more capable tools leaves Claude less ambiguity when selecting one and makes the tool surface simpler to navigate.

**Comment 2: the descriptions are too thin.** Nothing affects tool performance more than a very detailed description. Write three to four sentences, and go longer for a complex tool. State what the tool does, when Claude should and should not use it, what each parameter means and how it changes the behavior, and any caveats or limits. The new `action` parameter needs this treatment for each of its values.

**Comment 3: trim the response.** Send back only the fields Claude needs to decide its next step. Identify records with semantic, stable identifiers, such as slugs or UUIDs, in place of opaque internal references. An oversized response uses up context and makes the important parts harder for Claude to find.

**Comment 4: plan the names.** This agent will also get database and file storage tools. Once tools span several services or resources, put the resource first, as in `db_query` and `storage_read`, so selection stays clear as the library grows.